**JPMS modules in the Anthropic Java SDK**

JPMS (Java Platform Module System) packaging came to the Anthropic Java SDK in version 2.63.0, released on 2026-09-15. The SDK began publishing its jars as JPMS modules with a multi-release `module-info`, and it added module descriptors to the platform backend modules. The release listed a breaking change, but nothing changes for an app that uses the SDK on the classpath, including on Java 8.